Shortened session length is a session security setting for Claude organizations that caps how long any user's session can last. Once it is enabled, everyone in the organization has to sign in again after the chosen period has passed, and being actively at work in Claude does not extend the session. On Enterprise plans it is available to Owners, Primary Owners, and members whose custom role has the Identity & Access permission set to "Can manage." Console Admins have it too.